A product manager at a small agency wants a nightly summary of Zoom activity. One developer proposes keeping an always-open connection to Zoom, and the manager asks whether the two-person team should take that on.

The WebSockets runbook in the Zoom plugin for Claude ends with a guardrail comparing WebSockets, which hold a persistent connection, with webhook delivery, the alternative it names. Its advice has two conditions. If the use case does not need persistent low-latency delivery, webhook delivery may be simpler to operate. WebSockets are the choice when the developer can own connection lifecycle monitoring and reconnect behavior.

A nightly summary has no need for low latency, so webhooks may suit this team. Choosing WebSockets would mean taking on the work the runbook lists, including reconnect with backoff, heartbeat handling, and alerts after sustained failures.